**Q: What needs extra security attention before a Zoom Electron app goes to production?**

The `zoom-meeting-sdk-electron` skill singles out two areas: raw data and IPC (inter-process communication). The skill belongs to the partner-built Zoom plugin in Anthropic's knowledge-work-plugins repository and covers apps built on the Zoom Meeting SDK's Electron wrapper. Its warning is: "Raw data and IPC patterns require explicit security hardening in production."

An app that uses either pattern therefore needs deliberate hardening when it runs in production. Raw data integration is one of the topics the skill covers, with an example at `examples/raw-data-pattern.md`. A separate security note in the same skill says to keep the SDK key and secret server-side and to generate the SDK JWT on the backend.